**`BetaManagedAgentsAutoPolicyParam` in Go and `BetaManagedAgentsAutoPolicy` in Java**

`BetaManagedAgentsAutoPolicyParam` (Go) and `BetaManagedAgentsAutoPolicy` (Java) set the Claude Managed Agents `auto` policy, under which the server evaluates each tool call. Go SDK 1.72.0 and later use this arm of the `PermissionPolicy` union:

```go
OfAuto: &anthropic.BetaManagedAgentsAutoPolicyParam{}
```

Java SDK 2.63.0 and later use a builder:

```java
.permissionPolicy(BetaManagedAgentsAutoPolicy.builder().build())
```

An earlier release calls for an upgrade, or for building the request with cURL or `ant`.